The `/standup` skill in Anthropic's Engineering plugin (knowledge-work-plugins repository) takes its input in one of two ways. Under Option A, "Let me pull it", a user whose tools are connected just says `/standup`, and the skill has Claude gather everything automatically. Under Option B, "Tell me what you did", the user describes the work in a sentence. The skill's example for Option B is: "Worked on the auth migration, reviewed 3 PRs, got blocked on the API rate limiting issue."